**Briefing: the MT Newswires plugin for Claude**

MT Newswires is a plugin listed in the Claude marketplace at claude.com/marketplace/plugins/mt-newswires. The company introduces itself there with the line "Trusted real-time global financial news provider," and the page carries an "Add to Claude" link.

*What it delivers.* The plugin supplies news through an MCP server, the component that MT Newswires uses to deliver its reporting. According to the listing, this server provides financial news that is real-time and low-latency, meaning that it arrives with little delay.

*What it covers.* The listing names five areas of coverage:

1. Equities
2. Fixed income
3. Commodities
4. FX (foreign exchange)
5. Macroeconomics

The first four are classes of traded assets, while macroeconomics concerns the economy as a whole.

*Where the news originates.* The reporting served by the MCP server comes from MT Newswires' own global newsroom. MT Newswires says that this newsroom is "trusted by leading banks, brokerages, and data providers."

*Whose claims these are.* The word "trusted" appears twice in the listing, once in the tagline and once in the description of the newsroom. In both places it is MT Newswires' characterization of itself. The statements about real-time, low-latency delivery and the five coverage areas likewise come from the plugin's marketplace listing.